When a recipient can't open the link to a deck you shared from Claude Slides, send them a file instead. You can produce a web page in .html format, a .png image of the slide you're currently on, or a PowerPoint file with either your current fonts or basic fonts. All of these choices are found under the deck's Download control.